**We're on Claude Enterprise and I'm adapting the nonprofit policy template. Is the data paragraph any different from the Team version?**

One clause is added. On both plans, the data-handling section of Claude Academy's nonprofit policy template tells staff that the Primary Owner can export all conversations. On the Enterprise plan, the organization's compliance tools can also access conversations through the Compliance API, and the template discloses that in the same sentence:

> Our Primary Owner can export all conversations[; on Enterprise: and our compliance tools can access them through the Compliance API].

Keep the bracketed clause if you're on Enterprise and drop it on Team. Default data handling is otherwise the same on the two plans, including no training on your data by default.